Get Connector Request, part of the Claude platform's beta Connector Requests API, retrieves the organization's Connector Request for one directory connector. A Connector Request represents members asking for that connector. The endpoint uses the `GET` method, and the connector is selected by the `directory_connector_id` path segment.

```
GET /v1/organizations/connector_requests/{directory_connector_id}
```